After Claude runs a shell command in Claude Code, the transcript normally shows only a brief summary, for example the command itself and how many lines of output it produced. Every tool call is collapsed this way by default. To see the details, change the entire transcript to its expanded view by pressing `Ctrl+O`.